`iam:PassRole` is the permission a caller needs when setting `execution_identity` on a Claude Managed Agents agent on Claude Platform on AWS. The IAM principal that sets the role must hold `iam:PassRole` on that role, and the role must be in the same AWS account. No managed policy grants this permission. Scheduled deployments (beta) create their sessions as that role.